# How to add an ECDSA key when Claude Desktop objects to your DSA key

Use these steps when an SSH connection in Claude Desktop shows `SSH key type ssh-dss (DSA)` or an error about DSA keys. On Windows, run the commands in PowerShell.

**Before you start.** Run `ssh-add -l`. The steps below apply if your DSA key is in the list. If it isn't, follow the steps under **Details** in the warning or **View details** in the error. Don't move or remove the DSA key, and leave it in your SSH agent too, which may have your only copy.

1. Create the key and accept the default file name:

   ```powershell
   ssh-keygen -t ecdsa -b 384
   ```

   If you're asked whether to overwrite a file, enter `n` and continue with your existing `id_ecdsa` key.

2. Load the key into the SSH agent:

   ```powershell
   ssh-add
   ```

3. Add the key to each Linux or macOS server that you reach with the DSA key. Substitute the connection's **SSH host** value for `<host>`, and put `-p <port>` before the host if the connection has an **SSH port** value:

   ```powershell
   cat ~/.ssh/id_ecdsa.pub | ssh -o PubkeyAcceptedKeyTypes=+ssh-dss <host> "(echo; cat) >> .ssh/authorized_keys"
   ```

   For a Windows server, skip this command and add the line in `id_ecdsa.pub` to the account's `authorized_keys` file.

4. Test the key with `ssh <host>`, repeating `-p <port>` if you used it in step 3. Being signed in without entering your account's password shows that the key works.

Finish by quitting and reopening Claude Desktop.